What If Explorer is a plugin made by Lumin and listed in the Claude plugin marketplace on claude.com, where it is marked "Anthropic verified." Its listing describes its purpose in one line: "Discover possibilities you haven't considered: what-if questions and niche assumptions grounded in real-world events." By that account, the plugin works with what-if questions and niche assumptions, and the listing says these are grounded in events from the real world.